To reuse prompt content between turns, a language tutoring app runs a helper function that walks each request body, finds the final block and tags it. The developer is tired of maintaining that helper. The Claude Messages API can do the placement itself. Prompt caching relies on a `cache_control` marker, and when `"cache_control"` is set at the top level of the request body, the API automatically places the marker on the last cacheable block.

```json
{
  "model": "claude-opus-5-6",
  "max_tokens": 16000,
  "cache_control": {"type": "ephemeral"},
  "system": [{"type": "text", "text": "<tutor instructions...>"}],
  "messages": [{"role": "user", "content": "Correct my Spanish paragraph."}]
}
```

In this raw HTTP body, the field is a sibling of `model` and `messages`. It is an alternative to marking a specific block by hand, where the marker goes on the last block of the prompt's stable prefix.